Service-configured limits on the Claude API are enforced at the organization level. They are the limits that the service sets, and they apply to the organization as a whole. User-configurable limits are a second layer: an organization can set these itself for its workspaces. Setting them is optional, and they exist in addition to the organization-level limits that the API enforces.